**Where desktop extension uploads are logged**

Admins can upload desktop extensions globally, and org owners can upload them scoped to their organization. Either kind of upload leaves a record in the Claude Compliance API that holds the extension's `extension_id`, the manifest's version string in `version`, and optionally an `attestations` array. That record has the activity type `desktop_extension_uploaded`, and the feed can be narrowed to it with a type filter:

```
GET /v1/compliance/activities?activity_types[]=desktop_extension_uploaded
```